Microsoft Foundry (hosted on Azure) has the shortest model list for task budgets, the Messages API beta that lets Claude pace an agentic loop against an advisory token allowance. Supported there are Claude Opus 5.5, Claude Opus 5, Claude Opus 4.8, Claude Sonnet 5.6, Claude Sonnet 5.5 and Claude Haiku 5.5, and nothing else. Claude Opus 5.6 and Claude Opus 4.7 are absent from the list, as are all Claude Fable and Claude Mythos models.